**Anatomy of one Inference hooks exchange**

In Inference hooks, a Claude Enterprise feature, Claude sends a verdict request to the organization's AI security server and waits for allow or deny. This page follows one exchange from the server's side.

**The signature.** Each incoming request is signed, and the synthetic one sent by **Test connection** is no exception. The server verifies the signature with the webhook signing secret, which is created when the endpoint is first saved and displayed a single time. It must be copied before clicking **Next**, since the only later option is rotation. If the organization has no secret, the test stops at "Signing secret required"; click **Generate secret** under **Request signing** and test again.

**The static headers.** Up to 16 **Custom request headers** travel with every verdict request so that the server can authenticate its caller. Values are limited to printable ASCII and stored encrypted. After a save the page lists names only, and saving any header change requires retyping every value.

**The naming rules.** Names use standard HTTP token characters, with hyphens in place of underscores: `X-Gateway-Token`, not `X_Gateway_Token`. They can't collide with reserved names:

- request-framing headers, such as `Content-*` and `Host`
- proxy and cookie headers
- client-address headers, such as `X-Forwarded-*`
- the `webhook-*` signature headers
- the `X-Anthropic-*` prefix

**The reply.** A verdict must come back as HTTP 200, within the timeout, in a valid body. **Test connection** has a result for each way to miss. A late or absent verdict gives "Timeout". Any other status gives "Non-200 status", and because redirects aren't followed, they count as failures. A body that isn't a valid verdict gives "Unparseable response".